The communications lead at a small bakery chain is taking stock of what each add-on brings to Claude before she recommends one to the owner, who wants posts that sound like him. For Idiolect, a Claude marketplace plugin that makes Claude write in a user's real voice, she needs the exact list of tools.

Idiolect provides four:

```
get_my_voice
score_voice
rewrite_in_voice
draft_in_voice
```

The names line up with what the Idiolect listing describes. A user captures a voice once, and Idiolect builds a portable profile of how that person writes. The connector then returns drafts and rewrites that, the listing says, sound like the user, each scored on a voice-fidelity metric called LUAR. She notes for the owner that voice capture, the voice card and scoring are free, and that Pro unlocks full ghostwriting.